**Design note: Safety Case intake for an EFS platform on Amazon Bedrock**

*Context.* Our company serves Claude to end customers through Amazon Bedrock and offers them Enterprise Frontier Safeguards (EFS), which keeps retained prompts and responses in customer-controlled storage. A Safety Case is raised when automated review finds possible misuse. Anthropic's general EFS pages are written for Claude Platform, and Bedrock departs from them on workspaces, storage setup, Case delivery and Case alerts. The last three shape this design.

*Storage.* We configure it through AWS, not by the Claude Platform procedure. The S3 bucket and KMS key are saved on each end customer's Bedrock project, not on our account, with `aws bedrock put-project-data-retention-storage`.

*Delivery.* Files are the only form in which Safety Cases arrive on Bedrock. Each Case file appears in the bucket under `review-cases/` and lists the flagged transcripts, so the intake service reads the bucket and has no other Case feed.

*Alerting.* S3 event notifications are the Bedrock mechanism for learning that a new Case exists. We use them to tell reviewers that a file has landed.

*Response.* Whoever holds the bucket reads the transcripts, investigates, and saves `review-responses/CASE_ID.json` within 7 calendar days of the Case's arrival. A response with fields other than these is dropped:

```json
{
  "schema_version": 1,
  "case_id": "<id from the Case file>",
  "submitted_at": "2026-12-17T19:12:40Z",
  "determination": "no_violation",
  "policy_categories": [],
  "verdicts": []
}
```

*Why alerts matter.* If an end customer's Cases go unanswered and Anthropic can't reach us, that end customer might lose access to the models that EFS covers.